**Q: When Anthropic's buying agent hands a customer to a person, does the company learn anything from it?**

It does, because the agent explains why each time it passes a buyer to a rep. Anthropic's sales team treats every such escalation as feedback, according to sales development leader Carl Johnson's article of September 30, 2026 about the Claude-powered agent. Early on, most of the reasons were things that customers couldn't yet do on their own with Anthropic's self-service products. Those reasons shaped how the team improved the experience. Johnson reported that the share of conversations needing a person to help close the deal had fallen by about half.